**Worked example: three ways privilege leaks between agents**

Anthropic's guide "Zero Trust for AI Agents" observes that AI agents often run with elevated privileges or service accounts, and that identity systems designed for human users struggle to accommodate them. The mismatch creates exploitable security gaps. Consider a system with one high-privilege manager agent and one worker agent that should have limited rights, and follow three failures through it.

**Case 1: access flows down.** The manager delegates a task to the worker without applying least-privilege scoping, so the worker receives the manager's full access context. The guide names this failure unscoped privilege inheritance.

**Case 2: instructions flow up.** Suppose the low-privilege worker has been compromised. It relays valid-looking instructions to the high-privilege manager, which executes them without verifying the original user's intent. This is the confused deputy problem. Trust relationships in multi-agent systems are dynamic and often implicit, and the problem is amplified when agents routinely coordinate and delegate.

**Case 3: secrets carry over in time.** During a secure session, one of the agents caches credentials or keys for context reuse, and its memory is not properly segmented. An attacker later prompts that agent to perform an action that the attacker's own credentials would never allow. The agent pulls the cached secrets from the prior session and executes the request. The guide calls this memory-based privilege retention, and its effect is to escalate privileges across session boundaries.

The first two cases cross the boundary between agents, and the third crosses the boundary between sessions.